Claude Opus 5 halves the minimum cacheable prefix of Claude Opus 4.8, from 1024 tokens to 512. That minimum is the length a prompt prefix needs before prompt caching stores it, so prompts that were previously too short now create entries with no code change. The value isn't monotonic across generations, though. A 3K-token prompt caches on Claude Opus 5, Opus 4.8 and Sonnet 4.6, and silently fails to cache on Opus 4.6 or Haiku 4.5.